Resuming a Claude app eval skips every case and repetition pair that already has a row in `results.jsonl`. A harness failure written at that `(case, rep)` key would therefore never be run again. A refusal is different, because it is a graded outcome whose row notes the failure class in `grade` or `meta`. Harness failures stay out of the results file and can be logged in the sidecar `errors.jsonl`.